Owen has working AWS credentials and model access in Amazon Bedrock. He is setting up Claude Code by hand on both a Mac and a Windows laptop, and he wants it to send requests through his AWS account.

One environment variable enables Amazon Bedrock in Claude Code: `CLAUDE_CODE_USE_BEDROCK`, set to `1`. In Bash or Zsh:

```bash
export CLAUDE_CODE_USE_BEDROCK=1
export AWS_REGION=us-east-1  # optional if your AWS profile already sets a region
```

In PowerShell:

```powershell
$env:CLAUDE_CODE_USE_BEDROCK = "1"
$env:AWS_REGION = "us-east-1"  # optional if your AWS profile already sets a region
```

The region line is not always required. `AWS_REGION` matters in two cases only: when Owen wants to override the region on his AWS profile, or when that profile has no region. His Mac profile already names the region he wants, so there he sets just the first variable. The Windows profile has none, so he keeps both lines.